Sometimes a hook belongs to one particular Claude Code skill or subagent and not to a whole project. In that case there's no need to put it in a settings file or a plugin's hook file. Claude Code lets the skill or subagent declare the hook itself, in the format already used for hooks in settings. The definition goes under a `hooks` key in the component's YAML frontmatter.